With a launch date close, a startup founder building an AI-powered platform is looking for evidence that describing an app in words, instead of coding it by hand, saves real time. One reported figure comes from ChatAndBuild, a no-code app development platform on which people create AI applications in natural language. According to Anthropic's customer case study, ChatAndBuild with Claude reduced app development time by 90% for users building AI-powered platforms. The condition matters: the 90% is stated for that group of users, which is the group the founder belongs to. The case study gives the percentage without naming the Claude model version used or the baseline against which the reduction was measured.